**Q: Am I right that Claude Code resends the whole conversation after each tool call? And does that matter on a subscription?**

You're right, and it does matter. After a tool call, Claude Code appends the result and sends the entire conversation again. In Lydia Hallie's August 14, 2026 article, fixing a failing test in `utils.test.ts` takes five requests. A typical turn is lopsided, with tens of thousands of tokens going in and a few hundred coming out. The per-turn bill has three parts: cache reads (cheap reuse of stored server state) on the history, full input price on whatever is new, and the output price on the response. On a subscription you don't see these prices directly, but the same requests are what draw down your limits.